**Q: We're launching a product next quarter and I've never put together a campaign before. Can Claude's Marketing plugin help me map the whole thing out?**

A: It can, through the /campaign-plan command. This part of the Marketing plugin for Claude generates a full campaign brief, which is a planning document for the campaign. The brief has six components: objectives, audience, messaging, channel strategy, a content calendar and success metrics. A product launch like yours is one of the uses that the plugin's listing names for the command. The other examples it gives are a lead-gen (lead generation) push and an awareness campaign. For the individual pieces of copy, such as a landing page or press release, the same plugin offers /draft-content.